# Getting maximum visibility from Claude API traces

Timing and token counts can show that a run took too long, but explaining the delay or a failure often takes the actual prompts and responses. The same text lets you read whole conversations and turn real traces into evals. One caution applies: once exported, it is stored under the access and retention settings of your observability platform, which you should check against your organization's requirements. In Claude API OpenTelemetry tracing, the mode that exports this text on top of all metadata is Full content, or `content` in the Anthropic SDK.